**The Bedrock counterpart of a workspace without EFS**

*Claude Platform guidance mentions a workspace without EFS. On Amazon Bedrock, should I create a shared "no EFS" project to mirror that?*

You don't need one. Where Claude Platform instructions for Enterprise Frontier Safeguards (EFS) describe a workspace without EFS, a platform on Amazon Bedrock sends requests without a project. Include only the end customer's user profile ID, which tells Anthropic who the end customer is. With `InvokeModel`, for example, put `user_profile_id` in the body and leave out the `X-Amzn-Bedrock-ProjectIdentifier` header.

Check your routing carefully for end customers who do use EFS. A request that names no project can be served without EFS and with no error, so their requests must always name their project and its linked profile.